**Am I right that a Zoom app which only listens for events doesn't need OAuth tokens?**

You are right, provided you use the Webhook Only app type on Zoom Marketplace. A Webhook Only app receives event notifications, makes no API calls and needs no OAuth tokens. According to the App Types reference in the partner-built Zoom plugin for Claude, it is best for event logging and for triggering external workflows. The limit to keep in mind is the absence of API access: the app can be told that an event happened, but it cannot call the Zoom API in response.